**We run Claude Code in our CI pipeline with a token I generated using `setup-token`. If I log out of all sessions on my Claude account, does that token survive?**

It doesn't. Logging out of all active Claude sessions (Settings > Account on claude.ai) also signs you out of Claude Code, and that includes tokens created with `setup-token` for continuous integration (CI). The sign-out happens immediately, together with your browsers, mobile devices and desktop applications, so take your pipeline into account before you click "Log Out" and confirm. A `setup-token` token is treated differently from an API key here: API keys are unaffected by logging out of all sessions, while these Claude Code tokens are included in it.